**Q: What does a Claude Security results file look like, top to bottom?**

The report spec of the Claude Security plugin for Claude Code fixes the shape of `CLAUDE-SECURITY-RESULTS.md`. Its main headings run in this order:

```markdown
# Claude Security results

## Coverage

## Findings

## What was verified
```

Under the first heading comes a single paragraph. It says what was scanned (path, revision, mode and scope), when, and at what effort, and it gives the headline: how many findings at what severities, or that there were none. Coverage then states what was examined and what was not. Findings holds one entry per finding, and What was verified closes the report with a paragraph on the pipeline, the votes and the verification status.